**If I force JSON output on the Claude API, does Claude's thinking get squeezed into my schema too? I'd like it to reason before answering.**

Thinking stays unconstrained. With JSON outputs, the structured outputs feature configured through `output_config.format`, the response schema applies only to Claude's direct output. It doesn't cover thinking, tool calls, or tool results.

Claude can therefore think freely and still deliver structured output in its final response. Design the schema around the answer your code needs to parse.

Because tool calls sit outside the response schema too, validating them takes a separate feature: strict tool use, enabled with `strict: true` on tools, guarantees schema validation on tool names and inputs.